**The IB Terminology Reference: purpose and basic rules**

Anthropic's GitHub repository anthropics/financial-services holds reference agents, skills and data connectors for financial-services workflows. One of its plugins, pitch-agent, includes a skill named ib-check-deck, and that skill carries a file at `references/ib-terminology.md` titled the IB Terminology Reference. IB stands for investment banking. The file has three parts: a table of casual-to-professional word replacements, a list of language patterns to avoid, and a set of preferred phrasing patterns for IB materials.

The valuation entries show how the replacement table works. Where a draft calls a price a "cheap valuation", the reference offers "attractive valuation" or "valuation discount". At the other end of the scale, "expensive" becomes "premium valuation". In both cases an everyday adjective gives way to the phrase that the table labels the IB standard.

The patterns to avoid concern grammar, punctuation and voice more than single words. Contractions are written out in full, so "don't" turns into "do not" and "won't" into "will not". Exclamation points are described as generally inappropriate for IB materials. First-person phrasing is also on the list: a sentence that opens with "We think..." is recast as "Management believes..." or is put in the passive voice.

These rules can combine in a single line. A draft sentence such as "We think the shares won't stay at this cheap valuation!" breaks four of them at once. Under the reference it would read "Management believes the shares will not stay at this attractive valuation." The first person, the contraction, the casual valuation term and the exclamation point have all been changed.